Serializing every block of Claude's reply between turns has made a podcast network's ad-revenue chatbot awkward to maintain. Its developer would prefer to send back only the words the producer actually saw after Claude analyzed a spreadsheet.

That works for multi-turn conversations with Agent Skills in the Claude Messages API. The code execution container, identified by `container.id`, carries the execution state, so the earlier assistant turn can go forward as text alone. In the Python SDK, join the text blocks of the first reply, `response1`:

```python
assistant_turn = {
    "role": "assistant",
    "content": "\n".join(
        block.text for block in response1.content if block.type == "text"
    ),
}
```

The follow-up request includes this turn in `messages` and sets `"id": response1.container.id` in `container` beside the Skills, with the code execution tool in `tools`. A response whose stop reason is `pause_turn` is handled differently: it gets passed back as-is.